Lena runs tooling for a sailing club. Her Rust server's forecast tool has two audiences: members who read a paragraph and a script that needs numbers. She considered shipping two versions of the tool, one returning prose and one returning JSON as a string.

One tool is enough with `rmcp`, the Rust SDK for the Model Context Protocol (MCP). Its `CallToolResult`, the value describing a tool call's outcome, has room for both channels. The `content` field holds text meant for people. The `structured_content` field holds JSON that matches the output schema the tool advertises.

```rust
let mut result = CallToolResult::success(vec![ContentBlock::text(text)]);
result.structured_content = Some(value);
Ok(result)
```

In this snippet `text` is the readable forecast and `value` is the serialized data. Lena's members get the paragraph from `content`, while her script reads temperatures and wind speeds from `structured_content`.